Claude Code v2.1.210 and later scans a subagent's final report for instruction-shaped patterns. In a Claude Agent SDK application, a subagent is a separate agent instance that handles a delegated subtask, and its final report is the message that it returns to the parent agent. The scan takes place before the parent reads that report.